`mcp.fetch_duration_ms` records the time, in milliseconds, that the Claude for M365 add-in spent reading the list of the user's Claude account connectors. It appears on `agent.query`, the per-turn root span sent to a custom OpenTelemetry collector. The add-in reads the list in pages of up to 100 connectors, so the time can cover several requests. The value is about 0 when `mcp.fetch_status`, the attribute reporting how the read ended, is `no_auth`, since no request is sent. It is absent when that status is `not_attempted`.